A release manager asks who is accountable when an agent wrote most of a change that later breaks. Deepgram, the speech-model startup that rebuilt its engineering on Claude, keeps the answer with people through two rules. Every production change carries human sign-off, and every deliverable has one responsible human. Kris Efland, Deepgram's VP of Engineering, explained why in Anthropic's case study by separating code that runs from code that is correct. "Getting 'water through pipes' is easy now," he said. "Getting all the bugs out still requires reading the code."